Step 3 of the clinical-trial-protocol skill in Anthropic's anthropics/healthcare GitHub repository is a subskill titled Clinical Protocol Intervention Details, defined in `03-protocol-intervention.md`. It writes two parts of a clinical study protocol. Before finalizing, it tells Claude to run a completeness check on each. Section 6, Study Intervention, must have been generated with all required subsections, numbered 6.1-6.6. Section 7, which deals with intervention discontinuation and participant discontinuation or withdrawal, must include all three of its subsections, numbered 7.1-7.3.